**`scope` on API keys in the Claude Admin API**

`scope` is the field that replaces `workspace_id` on API keys in Admin API list, retrieve and update responses in Claude API version `2026-10-21`. For a key scoped to a workspace, including the default workspace, `scope.workspace_id` holds that workspace's real ID. For a key scoped to the organization, `scope` has no `workspace_id` and looks like this:

```json
{"type": "organization"}
```

The `workspace_id` filter on the API key list endpoint is unchanged.